**When agents in Claude Code must coordinate**

Some tasks require the agents doing the work to exchange information among themselves. Ordinary Claude Code subagents cannot do that, since their results go only to the main conversation. The alternative that Anthropic points to spreads coordination over separate sessions instead of keeping it inside a single one, and that design brings more weight and a higher cost. The feature is called agent teams.